**Which Claude Cowork plugin handles corporate deal and governance work**

Board minutes and consents drafted in a team's house format, entity compliance deadlines tracked across jurisdictions, closing checklists, disclosure schedules, and large-scale M&A diligence with a cited tabular review all come from a single add-on in Claude Cowork. Legal teams have twelve practice-area plugins to choose from, and the one that does this set of tasks is called Corporate Legal.